**The review file in the portfolio-rebalance-review skill**

The portfolio-rebalance-review skill, part of Anthropic's Claude for Financial Advisors plugin, ends with Step 6 (Output). That step instructs Claude to read `templates/drift-analysis.md` before writing, to keep the template's section headings and line labels unchanged, and to put everything into a markdown file first. The drift analysis, which compares the allocation with its targets, opens the file in the template's structure, and its Executive Summary sits at the very top.

Two parts are always present: the Executive Summary and the drift analysis table. The rest depend on which earlier steps ran. Risk & Scenario Analysis and Further reads appear if Step 2b, the platform analytics step, ran. If Step 4 ran, the draft rebalance plan appears with its tax impact summary, and the before/after allocation comparison comes directly after it. Step 3 contributes a model mapping table. Step 5 contributes the rebalance rationale memo, built from `templates/rebalance-rationale-memo.md`. Since the file carries client portfolio and account data, it is meant to hold what the review needs and nothing more.

The Executive Summary runs three or four sentences and is addressed to the advisor. It says where the household stands against its reference, such as IPS targets or a model portfolio, and picks out the one or two differences that matter most. Each difference is described as within or outside that reference, never as good or bad. Where a figure has no reference, the wording is "no stated reference on file"; "typical" and "high" are not allowed.

The file is written in the advisor's voice or in none. Claude does not appear as "I", "me" or "my" in the drift analysis or in the rationale memo, a books-and-records item that other people read without the conversation around it.